**Resolve first, then check the directory**

Any path that Claude supplies for a browser upload was composed while untrusted web content was in view. Your executor therefore follows symlinks and `..` segments to the real location and accepts it only inside an allowlisted directory reserved for the task's files. Meeting that bar is the condition for enabling the member of `browser_toolset_20260801` that bypasses the native chooser and sets files on an `<input type="file">` element addressed as `{"type": "ref", "ref": "ref_12"}`. Its name is `file_upload`.